Boris Cherny, the creator of Claude Code at Anthropic, described a big shift in his own time during the Office Hours interview with Spotify's Niklas Gustavsson. Implementation took less of it, he said, because Claude Code does that work in the background while he does other things. The freed time had filled with thinking about what's next, talking to customers, and much more prototyping than he expected. Some of the prototyping was for external products and some for internal automations.